A backend developer at a recruiting firm gets a message from the front-end team: the embedded interview room is rejecting users with a 401, and sometimes it complains about the signature. He needs to know where to look.

The fast decision tree in the Meeting SDK Web 5-Minute Preflight Runbook, part of the Zoom plugin for Claude, has a branch for this symptom: "401/signature errors -> backend signature claims/time skew/app credentials mismatch."

A Zoom Meeting SDK Web integration depends on a signature/JWT that the backend generates, along with Meeting SDK app credentials (Client ID and Secret). The branch gives three suspects. The claims in the backend-generated signature may be wrong, there may be time skew (clocks that disagree), or the app credentials may be mismatched. The developer inspects the signature claims, checks the time, and verifies the Client ID and Secret.